**Q: A teammate made an admin key for our Claude Console organization yesterday and only wrote down its name. He says we can reveal the value later from the settings page. True? And how would I recognize it if he pasted it somewhere?**

No, he can't reveal it later. The Claude Console displays the full secret of a Console Admin API key, the key programs use to manage the organization, a single time, at the moment the key is created. That is when to copy it and put it in your secrets manager.

Recognizing it is easier. The secret of a Console Admin API key begins with `sk-ant-admin01-`, so search for that prefix wherever he may have pasted it.